**Decision guide: is AI Fluency for Scientists the right course for you?**

AI Fluency for Scientists is a course on Claude Academy, currently in beta. It is a structured program that teaches scientists to approach their work in an AI-fluent way. Four questions help settle whether it fits.

*Do you work in the life sciences?* The course is written for working life scientists, whether the work happens at the bench, at a computer or in the clinic. It assumes no prior experience with AI.

*How much time do you have?* There are 40 lessons, about 3 hours in total. A single lesson runs 2 to 7 minutes, and most lessons are hands-on exercises that you carry out in Claude.

*Do you need a credential?* The course awards no completion badge. What you take away is a set of abilities and three things that you build.

*Do these abilities match your need?* By the end you should be able to:

- get help with the analysis of sensitive data while the data itself stays unshared;
- request answers that you can verify, because the code, assumptions and sources are shown;
- hand off an entire workflow and test whether its result deserves trust.

The three things that you build are:

| What you build | What it does for you |
|---|---|
| A workspace | Claude already knows your research, so you stop explaining it |
| An agent | It finds new papers in your field and reports to you every week |
| A five-task benchmark | It shows whether a new model is better at your work |